Anthropic's article "How to scale agentic coding across your engineering organization" says that the most persuasive measure of impact is sometimes the simplest one: concrete examples of tasks that now take a fraction of their previous time. In the article's view, when a team can point to specific, meaningful efficiency gains from agentic coding, the value becomes self-evident.